On Amazon Bedrock, with telemetry off, or in some other setups, version 2.1.281 or later is needed before Claude Code will read a project's AGENTS.md instructions file in place of a missing CLAUDE.md. Outside such setups the requirement is lower, at 2.1.277 or later. These two version numbers are the stated requirements for Claude Code's AGENTS.md reading.